Every Monday a finance analyst exports a spreadsheet and drags it onto the same Confluence page. He wants a script to do it, and he is unsure what happens when last week's file has the same name.

The confluence-api skill in Anthropic's claude-tag-plugins repository documents uploads on Confluence's v1 API, which lives under `/rest/api/`. The request is multipart, and the header `X-Atlassian-Token: nocheck` is required:

```
POST /rest/api/content/{id}/child/attachment
Content-Type: multipart/form-data
X-Atlassian-Token: nocheck
```

Here `{id}` is the content that receives the file. The spreadsheet goes in the form field `file`, and `comment` and `minorEdit` are optional fields. His filename question has a direct answer: uploading the same filename creates a new version of the attachment. He can review that history with `GET /api/v2/attachments/{id}/versions`.